**Q: How do I make my Claude Agent SDK agent read only my repo's config and nothing else on the machine?**

Set the `setting_sources` option of `ClaudeAgentOptions`. It controls which filesystem settings the SDK loads, including slash commands, CLAUDE.md, subagents and hooks. The value `["project"]` loads only the project's `.claude/` directory. In Python:

```python
from claude_agent_sdk import ClaudeAgentOptions

options = ClaudeAgentOptions(
    model="claude-opus-5-5",
    cwd="chief_of_staff_agent",
    setting_sources=["project"],
)
```

Set the option explicitly so that you decide what gets loaded. Since claude-agent-sdk 0.2, leaving it unset loads every source, including your personal `~/.claude` settings. If your hooks are configured in `.claude/settings.local.json`, use `setting_sources=["project", "local"]` instead, because that file belongs to the `"local"` source.